Pilots of a crop survey drone service chat with Claude about flight plans, and the team notices that some changes make the next request much pricier than others. Renaming a parameter hurt the most, while attaching an aerial photo cost less.

Claude prompt caching builds its prefix in the order `tools` → `system` → `messages`, and a change at one level invalidates that level and every level after it. Tool definitions come first, so editing a tool's name, description or parameters invalidates the entire cache: tools, system and messages.

Two other changes reach only the last level. Changing the `tool_choice` parameter invalidates message blocks alone, and so does adding or removing an image anywhere in the prompt. In both cases the tools and system caches remain valid. Leaving tool definitions as first sent during a conversation keeps the cached prefix matching.